The **Connection** section of a tunnel's page in the Claude Console supplies two values for Claude Platform MCP tunnels (research preview). The **Domain** looks like `abcd1234.tunnel.anthropic.com`, and the **Token** is shown by clicking the eye icon. The quickstart creates its directories and then exports both values, shown here for macOS and Linux:

```bash
mkdir -p mcp-tunnel/{config,data}
cd mcp-tunnel
export TUNNEL_DOMAIN=YOUR_TUNNEL_DOMAIN_HERE
export TUNNEL_TOKEN='eyJ...'
```